# Architecture and capability: two lessons from Contract Reasoning

The authors of Contract Reasoning, the contracts skill in Anthropic's Claude for Healthcare plugin, built two adversarial corpora to test extraction models, scoring each candidate with the same rubric against verified answer keys. One corpus measures paraphrase recall, hiding facts behind negation traps, defined-term indirection and substitutions like "carrying charge" for "late fee". The other measures amendment-chain resolution, meaning whether an answer wrongly states a superseded term as current. The two tests led to different conclusions.

On amendment chains, the skill's README says the deciding factor is architecture, not model. When each document was read on its own, only 53–64% of chains were resolved, and a displaced base term was asserted in 80–98% of the families that had one. When a whole amendment family was grouped into a single extraction call, all four tested models (labelled opus, fable, sonnet and haiku) reached about 87–93% resolution, and the stale-term trap rate fell to 0–8%.

Paraphrase recall, by contrast, is described as capability. A small model reads past disguised vocabulary, and no later pass can restore what extraction never captured.

Haiku illustrates both points. With families grouped it resolved 88% of chains, inside the same band as the others, yet its paraphrase recall was 72%. Its misses are invisible to the rescue pass, in which reader agents finish what the sweep couldn't. It also sent 26% of documents to rescue, and its rejected quotes triggered retries. At 590 seconds on the one test machine, it had the slowest 500-document sweep of the four, and the README does not recommend it.